An event planner, Sofia, is preparing for a venue walkthrough. The details are scattered: the appointment sits in her calendar, the team's discussion is in a public channel called #spring-gala, and the floor plan is a photo on her phone. She wonders whether one conversation can pull all of it together.

A direct message (DM) with Claude in Claude Tag can draw on three sources. The first is her daily tools, meaning calendar, email, and files, reached through her own connectors. The second is any public channel in the workspace, by search, when she names it. The third is anything she brings to the conversation: file attachments, images, or pasted text.

Sofia attaches the floor plan image, names #spring-gala, and asks Claude to check her calendar for the walkthrough and write a list of points to raise with the venue.